`/product-tracking-business-case` is the opening step of the Product Tracking Skills plugin, a product analytics workflow in the Claude plugin marketplace. It generates a stakeholder-ready justification for the tracking work. The next skill, `/product-tracking-model-product`, scans the codebase and maps the product's entities and its value flows, so the product is modeled before the audit and planning steps run.